**Q: I've shipped plenty of AppKit apps, and for my Zoom Video SDK client I planned to merge what's on screen and the state of the session into one model. Does the Zoom plugin recommend that?**

It recommends the opposite. The macOS design guidance in the Video SDK skill of the partner-built Zoom plugin, found in Anthropic's knowledge-work-plugins repository on GitHub, reads: "Separate render state from transport/session state." Render state is the state of your views and windows, while transport/session state concerns the connection and the session itself. The plugin's architecture gives "View/Window Render State" its own place, driven by the Session Coordinator. That coordinator is also the component that calls the Zoom Video SDK for macOS and receives the SDK's delegate/event stream.